**Growth Drivers in the initiating-coverage report**

Growth Drivers is one part of the equity research report described in `task5-report-assembly.md`, the Task 5 (Report Assembly) reference for the initiating-coverage skill. The skill belongs to the equity-research vertical plugin in Anthropic's anthropics/financial-services GitHub repository. Growth Drivers runs 800-1,200 words and sits within the Financial Analysis pages, 18 to 30. It covers 3-5 key growth drivers. Each driver is quantified with a specific opportunity size, given a timeline and milestones, and backed by supporting data from the financial model.